**Dollars or cents? Building a dashboard on Claude's org-level cost endpoint and need the unit for `amount`.**

Cents. In the Usage and Cost Analytics API, `GET /v1/organizations/analytics/cost` returns its amounts in cents, so an `amount` of 25000 means $250. Sum `amount` across the rows you care about and divide by 100 before showing a dollar figure. The unit carries into anything you calculate from it: dividing a `/cost` amount by the matching token count from `GET /v1/organizations/analytics/usage` produces cents per token, which needs the same conversion before you compare it with a dollar price on Anthropic's Pricing page.